A business school student is preparing a class presentation on how software companies choose AI suppliers. She wants a real example of a condition a buyer set about its data, and how the supplier responded.

Otter, the AI Meeting Assistant, provides one in Anthropic's case study on its adoption of Claude. Privacy and security requirements were as crucial to Otter's choice as technical performance. One of those requirements was zero data retention with Anthropic, meaning that Anthropic would not keep Otter's data.

Richard Tasker, Director of Product Management at Otter, described the outcome: "The Anthropic team was really accommodating in working with us. One of our requirements was zero data retention with Anthropic, which they agreed to—that was key for us." The student can present it as a term that Otter asked for and Anthropic accepted in this relationship.